A new hire at a genealogy website has been told to connect the family-tree importer to the agent system that the company runs in-house. He searches for a special client library and a separate manual, and finds neither.

He needs neither. The company uses self-hosted Claude Managed Agents, whose documentation relies on two terms. "The hosted service" is the service as Anthropic runs it. "Your server" is the service as you run it, with its own database. Both have the same API.

His importer code can therefore reach the company's server with the SDK, and his scripts can use the `ant` CLI. The rest of the Managed Agents documentation applies to the server as well. The match is not total, though: some features exist only on the hosted service, so he should read the listed differences from the hosted service before depending on a feature.